**Q: I'm benchmarking two agent setups on the Claude API with caching on. How do I stop the second one from benefiting from the first one's cache?**

Give each variant its own unique prefix. The Claude Cookbook's cost optimization notebook (August 9, 2026) prepended a per-variant nonce, a one-off string made from a tag and `time.time_ns()`, to the system prompt so that each variant started with a cold cache. In Python:

```python
import time

prefix = f"({tag} {time.time_ns()})\n\n"
system = prefix + SYSTEM_PROMPT
```

Build the prefix once at the start of a variant's run and reuse it on every turn, so caching still works within that run. In the notebook, both the unmanaged and context editing runs read 0 tokens from cache on turn 1.